**Eligibility check: the gate before passing ZDR to your own customers**

Claude Platform's eligibility check tells a company that builds on Claude which of its own customers, known as end customers, may be offered zero data retention (ZDR). The company runs the check before making the offer. Only certain models fall under it. For those models, the result decides how each customer's data is kept: anyone found not eligible has to be served under standard data retention.